**The plugin installed event in Claude Code telemetry**

The plugin installed event is one of Claude Code's OpenTelemetry events that an organization can export to its own backend. For non-official plugins, meaning those outside the official marketplace tier, it leaves out the name fields entirely. This differs from the plugin loaded event, which fills its name fields with the string `third-party`. Setting `OTEL_LOG_TOOL_DETAILS=1` stops the omission, and the names of non-official plugins are then included.